A platform administrator oversees thirty GitHub repositories and would like to make one review check mandatory across all of them in a single sweep. Only some have been set up for it.

A blanket rule is a mistake with Claude Approvals, the check that reports who still has to approve a pull request. He should require it only where the default branch has a root policy file (`.claude/approvals.yml` in the repository's root), or where a rule in the organization policy matches the repository. Anywhere else, a required check can block merges.

In each repository that qualifies, he needs admin access. For the default branch and every other branch he chose to gate, he turns on GitHub's setting that requires status checks to pass, adds **Claude Approvals**, and selects the Claude app that reported it as the source.